**Q: The sales prep artifact Claude made has good content but looks ordinary. Does saying things like "make it top-tier" do anything, or is that just fluff?**

It has an effect. Design-quality cues in the prompt, such as "top-tier design" or "industry-leading aesthetic," set the quality bar and push Claude toward stronger execution than its default output. Put them in the request where you ask for the artifact, the briefing document Claude creates for your call. For a healthcare sales brief, you could write:

```
Create an artifact I can scan before my next call. Follow top-tier design
standards, with the aesthetic of an industry-leading MedTech company
meets a top creative agency.
```